# Questions and answers: renewal and cancellation on Claude Enterprise plans

**We have Chat and Chat + Claude Code seats. What happens when our contract renews?**
An existing usage-based Enterprise organization that sees those two seat types in **Organization settings > Members** moves to the single Enterprise seat model at its next contract renewal.

**Does that apply to every organization with those seats?**
No. HIPAA-ready Enterprise organizations are provisioned with separate Chat and Chat + Claude Code seats and are not eligible for the single Enterprise seat.

**We recently signed a new Enterprise contract. Do we need to decide who gets Claude Code?**
Your plan uses the single Enterprise seat, which includes Claude Code access for all members. Chat and Chat + Claude Code are legacy types and are no longer offered for new Enterprise contracts.

**How is a self-serve Enterprise plan cancelled?**
An Owner or Primary Owner cancels it in **Organization settings > Billing**.

**Will members lose Claude as soon as the self-serve plan is cancelled?**
They will not. The cancellation becomes effective when the current annual billing cycle ends, and the organization has access up to that point.

**What if our Enterprise plan is sales-assisted?**
Raise the cancellation with your Anthropic Contact or with the Anthropic Sales team. The same contacts take questions about an upcoming renewal from organizations on the legacy Chat and Chat + Claude Code seats.